**What should a worker's prompt say if users need to see its draft forming in real time?**

Ask for two steps in a fixed order. A subagent in a Claude Managed Agents (beta) multiagent session should first write its answer as a plain assistant message in its own thread, and only then report to the coordinator. For instance:

```
Write your complete draft as a regular assistant message in this thread.
After it is written, send your report to the coordinator.
```

The first step matters because only plain assistant text is previewed. The report rides `agent.thread_message_sent`, an event that never produces preview deltas. Your client still has to open that subagent's own thread stream with the `event_deltas[]` opt-in, since a child's previews are not cross-posted to the session-level stream.